Iterating `stream.text` with `.each` is how the Anthropic Ruby SDK supplies the text pieces of a streamed Claude API response. Here `stream` is the object returned by `client.messages.stream`, and the block runs for every piece of text. One condition applies: the stream must not have been consumed yet, since `stream.text` yields nothing on a consumed stream.

```ruby
stream = client.messages.stream(
  model: :"claude-opus-5-6",
  max_tokens: 64000,
  messages: [{ role: "user", content: "Write a limerick about rain" }]
)

stream.text.each { |text| print(text) }
```